Before rolling out the commercial-legal plugin from anthropics/claude-for-legal, a firm's managing partner asks whether work on one client's contract could draw on files belonging to a different client. The answer depends on the `Cross-matter context:` flag in the practice-level CLAUDE.md, the plugin's practice profile. The flag is `off` by default.

The plugin's matter-workspace skill, which keeps each matter in its own folder under `matters/`, sets the rule for that state: while the flag is `off`, a skill working in matter A is never to read files in `matters/B/` for any other matter B. The skill's wording is emphatic ("Period."), and it describes this as "the confidentiality guarantee the setting exists to provide." The partner can check the current state by reading the flag's line in CLAUDE.md.